**Q: What actually makes a Claude Enterprise bill go up or down?**

According to Anthropic's webinar "Controlling Cost and Maximizing Value: Guidance for Enterprise Admins," two things drive a Claude Enterprise bill: the tokens used and the model doing the work. The first factor is how much usage there is, counted in tokens, and the second is which Claude model handles that usage. Understanding these two drivers is the first learning goal the webinar lists. The controls the webinar covers include model defaults and model access, along with spend limits at the org, group and member level.